Before the ski season opens, a resort's developer wants the morning snow-report generator, and nothing else on the company's Azure estate, to be able to call Claude. She asks which values she should check on the incoming Microsoft token.

With Workload Identity Federation, the `match` block of a federation rule decides which Microsoft Entra tokens can be exchanged for Claude API access. The recommended block has three checks. `claims.oid` holds the managed identity's full object ID and names the workload. `claims.tid` holds the tenant ID. `audience` holds the exact `aud` value read from a decoded token, which makes the rule reject tokens issued for other applications.

```json
"match": {
  "audience": "<APP_ID>",
  "claims": {
    "oid": "<OBJECT_ID>",
    "tid": "<TENANT_ID>"
  }
}
```

For v2.0 tokens, `aud` is the client ID of the app registration that represents the Claude API audience. For v1.0 tokens, it is an identifier URI such as `api://<APP_ID>`.